Removing or editing tests partway through a long agent task can leave a project with functionality that is missing or buggy. For work that Claude carries across multiple context windows, the prompt should state that risk directly, along with the rule that follows from it. Anthropic's example of such a reminder reads: "It is unacceptable to remove or edit tests because this could lead to missing or buggy functionality."